**Which exception should my `except` clause catch when stepping down through fallback credit retries in Python?**

Catch `anthropic.BadRequestError` and nothing broader. It is the Python SDK's exception for a 400 error, the only error that should move you to a simpler retry. For context, fallback credit is the Claude Platform beta (header `fallback-credit-2026-07-01`) in which a refusal's credit token gets a retry on another model billed at cache read prices.

A 529 error saying that redemption is temporarily unavailable is a different situation. It keeps the token, and the SDK retries the request for you. Stepping down on that error would push you toward the no-token retry, which surrenders the credit and is billed at the normal price.